**Q: Accuracy matters most for my RAG app. What does reranking cost me?**

Latency and a small fee per query. The Claude Cookbook guide "Enhancing RAG with contextual retrieval" (September 13, 2024) says reranking adds 100-200 ms of query latency and per-query API costs of about $0.002. Reranking retrieves more candidates than needed and has a specialized model, Cohere's `rerank-english-v3.0` in the guide, score them and keep the best. In return, the full reranking pipeline reached 95% Pass@10 on the guide's codebase dataset, so the correct chunk appeared in the top 10 for 95% of queries, the best precision tested. The guide recommends it for systems that need maximum accuracy and can tolerate the added latency.